**`type` and `url` in a Claude Code `managedMcpServers` entry**

`managedMcpServers`, the managed setting for giving Claude Code users remote MCP servers (v2.1.259 or later), restricts both the transport and the address of each entry. The `type` must be `http` or `sse`, with `streamable-http` accepted as an alias for `http`. The `url` must begin with `https://`. A plain `http://` URL is refused, and pointing it at `localhost` makes no exception.

```json
{
  "managedMcpServers": {
    "search": {
      "type": "http",
      "url": "https://search.example.com/mcp"
    }
  }
}
```